A `srvtoolu_...` ID, such as `srvtoolu_01ABC123`, identifies the `server_tool_use` block in which Claude calls the Claude API's tool search tool, the feature that finds tools in a catalog on demand. That search runs on Anthropic's servers, and the developer must never answer it with a `tool_result`. The API rejects a request that does. A `tool_result` belongs only to the `tool_use` block in which Claude calls the tool it discovered, for example one with the ID `toolu_01XYZ789`.